Requests sent from the Claude Console or with a Workload Identity Federation token carry no API key, so their `api_key_id` is `null` and no key ID selects them. A report from Claude's beta Usage and Cost Analytics API that filters by key can still count this keyless usage. The way to do it is to add one empty entry to the key filter in the query string:

```text
api_key_ids[]=
```